**Q: Sending a `tool_result` back to Claude with thinking enabled. Can I trim or drop the thinking block to save tokens?**

Leave it intact. In the Claude API, the request that carries your `tool_result` contains every block from the previous turn (the tools configuration, user message, thinking, text response and tool use request) followed by the `tool_result` itself. The thinking block that accompanied the tool request should go back entire and unmodified, with its signature included. That rules out shortening the reasoning, rewording it, or removing the signature before you post the result. Keep the block exactly as Claude returned it and send it along with the tool result it corresponds to.